**Why an Owner or Admin cannot turn on the Claude Compliance API**

An Admin in a Claude Enterprise organization who looks for Organization settings > API will not find the page, because it is hidden from that role. An Owner can open it, yet the switch for enabling API access is missing from their view. Both behaviors are expected: enabling or disabling the Claude Compliance API is reserved for the Primary Owner, who is the person to ask.